**Upgraded the Anthropic Go SDK to v2. Client builds fine, every single request fails. I pass a key and a profile.**

Passing both is the cause. The Go SDK v2 (Claude API version `2026-10-21`) takes its credential from one of `option.WithAPIKey`, `option.WithAuthToken`, `option.WithConfig`, `option.WithProfile` or `option.WithFederationTokenProvider`. Giving two of them to `anthropic.NewClient` is an error. Because `NewClient` has no error return value, the failure appears on each request the client makes.

```go
// v1 sent the API key and logged a warning; in v2 every request fails
client := anthropic.NewClient(
	option.WithAPIKey(apiKey),
	option.WithProfile("work"),
)
```

Choose one credential option and remove the other:

```go
client := anthropic.NewClient(option.WithAPIKey(apiKey))
```